**The Google Cloud half of Claude CMEK, stage by stage**

CMEK (customer-managed encryption keys) for Claude with Google Cloud KMS begins with four stages inside Google Cloud:

1. Create a key ring, or pick one that exists.
2. Create a key that carries a label with the Anthropic organization ID.
3. Grant Anthropic's service account access to that key.
4. Obtain the key's full resource name.

The resource name then goes to whoever adds the key in Claude. All four stages can be carried out in the Google Cloud console or with the gcloud CLI.